**Q: Once I hand out the role, what can Anthropic actually do inside our Azure tenant?**

Very little. In a Claude customer-managed encryption key (CMEK) setup on Azure Key Vault, Anthropic acts through its application `anthropic-cmek-client-us`, which asks for no Microsoft Graph permissions. The role you assign is **Key Vault Crypto Service Encryption User**. It allows two things: reading the key's metadata, and using the key to wrap and unwrap other keys.

Where you assign it matters. In the portal, open your vault, select **Keys**, and open the key itself rather than the vault. On the key's **Access control (IAM)** tab, click **Add > Add role assignment**, pick the role, and add `anthropic-cmek-client-us` as the member.